**Linked billing emails are not guaranteed**

Linked billing emails are the messages Anthropic sends customers about linking, certain connection endings, and spend caps. Linked billing is the Claude Platform beta feature that bills an app's Claude API usage to a customer's organization. Anthropic doesn't guarantee that any of these emails is sent or delivered, and some organizations get none at all. An app should tell the customer itself whenever it unlinks them, and it shouldn't rely on email to tell them that they're linked.